**Worked example: a startup check for message thread support**

A Python service lets operators pick a Claude model by configuration. It should use message threads, the beta Messages API feature that lets later requests carry only new messages, just for models that support them. A plain lookup does the job:

```python
THREAD_MODELS = {
    # Claude 4 series
    "claude-opus-4-8", "claude-opus-4-7", "claude-opus-4-6",
    "claude-opus-4-5-20251101", "claude-sonnet-4-6",
    "claude-haiku-4-5-20251001",
    # Claude 5 series
    "claude-opus-5", "claude-opus-5-5", "claude-opus-5-6",
    "claude-sonnet-5", "claude-sonnet-5-5", "claude-sonnet-5-6",
    "claude-haiku-5-5",
    "claude-fable-5", "claude-fable-5-1", "claude-fable-5-2",
    "claude-mythos-5", "claude-mythos-5-1", "claude-mythos-5-2",
    # Preview
    "claude-mythos-preview",
}

def use_message_thread(model: str) -> bool:
    return model in THREAD_MODELS
```

The set has 20 entries. Six are from the 4 series: four Opus versions, claude-sonnet-4-6 and claude-haiku-4-5-20251001. Two of the six identifiers end in a date, `claude-opus-4-5-20251101` and `claude-haiku-4-5-20251001`. Thirteen are from the 5 series, where Opus, Sonnet, Fable and Mythos have three versions each and Haiku has only claude-haiku-5-5. The last is claude-mythos-preview.

With `model="claude-sonnet-4-6"` the function returns `True`, and the service adds the `thread` parameter and the `message-threads-2026-08-12` beta header. For a model outside the set, it sends the full conversation on every turn.

Four platforms offer the feature: the Claude API, Claude Platform on AWS, Claude Models on Google Cloud (Anthropic managed) and Microsoft Foundry. It is in beta on all four, with no exception.

The function name says "message thread" on purpose. Session threads in Claude Managed Agents are something else, and this list doesn't describe them. Message threads are switched on per request through the Messages API `thread` parameter.